**Q: No Continue with Claude dialog when adding my connector. Where do I start?**

Start by confirming that Anthropic has turned the dialog box on. With sign-up from your connector (part of the Sign in with Claude beta), it stays off for your listing until you ask for it. In the Claude Console, open your OAuth app's **Settings** tab, find the connector under **Connectors**, and read the **Sign-up with Claude** column. **Live** means the dialog box reaches your users within about 2 hours, while **Test link only** means it appears only on the test page.

If Anthropic turned it on less than 2 hours ago, wait and try again before looking for other causes.